**Does a telemetry destination receive message and tool content?**

Spans exported to a telemetry destination either hold metadata alone or also carry message and tool content. Anthropic's Compliance API shows which was chosen at registration: `traces.content_mode` reads `"metadata_only"` or `"content"`. Whether traces are received at all is the boolean `traces.enabled`. A per-span cap on content bytes appears as `traces.max_content_bytes`, and its absence means the destination set no bound, leaving only Anthropic's maximum. These settings come with the `platform_telemetry_destination_created` activity from `GET /v1/compliance/activities`.